**Q: I just created a second Claude API key and want to try it once with `ant` before replacing the one in my `~/.zshrc`. Is editing the file and reloading the only way?**

No. The `ant` CLI has a flag for a one-run override: `--api-key-stdin`. Add it to the command and pipe the key in on standard input. In this example, `new-key.txt` holds the key you want to test:

```bash
cat new-key.txt | ant models list --api-key-stdin
```

That run uses the piped key in place of the value in `ANTHROPIC_API_KEY`. The override lasts for that single run, so your startup file stays untouched and the next `ant` command goes back to your usual key.